**Q: I want Claude to move a card between columns on a desktop board. What will that request look like in the computer use toolset?**

For a point-to-point move, `computer_toolset_20260801` has `left_click_drag`. Your handler presses at `start_coordinate`, drags to `coordinate` and releases there:

```json
{
  "type": "tool_use",
  "id": "toolu_01Ed6j9VnA3yPw5rB8cQ2gSe",
  "name": "left_click_drag",
  "toolset_name": "computer",
  "input": {
    "start_coordinate": [200, 300],
    "coordinate": [600, 300]
  }
}
```

Drags that this member can't express are assembled from three others. `mouse_move` positions the cursor without clicking, which also serves for hovering, while `left_mouse_down` and `left_mouse_up` press and release the left button at the cursor's current position. Implement those too if your application has such drags.